Effort level is one of the model settings in Claude Enterprise. Higher effort uses more tokens than lower effort, which matters for organizations on usage-based billing. Admins have two controls over it: they can set the level that new conversations start at, and they can cap the highest level that members are able to select. As a model setting, it changes how quickly members reach a spend limit, not where usage pauses.